**Project threads and repository configuration**

A thread in a project, when it runs in a Claude Code self-hosted environment, doesn't apply any repository's `.claude/settings.json` as project settings. No repository's `.mcp.json` loads, and no repository's skills load. This holds wherever the thread starts. To make a skill available to those threads, add it to the runner image, the image for the process that executes sessions on your infrastructure. Self-hosted environments are in public beta on Team and Enterprise plans.